**Checking a requester's current spend on a pending request**

Someone reviewing an open request for a higher spend limit may want the requester's up-to-date spending next to it. The Claude API delivers both in one response: listing requests with `GET /v1/organizations/spend_limit_increase_requests` attaches live spend information about the requester to each entry that is still pending. That information is found under the key `spend_summary` in the List Spend Limit Increase Requests response.